A chemistry teacher wrote a one-file HTML flashcard maker that calls Claude from the page itself. The request works from her terminal, but the Claude API won't accept it from the browser.

A call sent directly from a browser is a cross-origin (CORS) request, and the Claude API accepts one only when it includes this header:

```
anthropic-dangerous-direct-browser-access: true
```

Two limits come with it. First, some organization and workspace settings, including legacy zero data retention (Legacy ZDR) and HIPAA readiness, block browser requests even when the header is present. Second, the header hides nothing: anyone who uses the page can read the key in its code. If she shares the flashcard maker with her class, every student can see her key. For that version, the page should call a back end of her own that holds the credential and calls the Claude API.